While reviewing a colleague's wiki scripts, a support engineer notices that some calls begin with one path prefix and some with another. She wonders whether half of them are mistakes.

They may all be correct, because Confluence Cloud has two versions of its REST API. The confluence-api skill's endpoint reference, in Anthropic's claude-tag-plugins repository, places v2 under `/api/v2/` and v1 under `/rest/api/`. Version 1 holds the legacy endpoints and also CQL search, so a script that searches with CQL calls `/rest/api/` even when it reads pages and spaces through v2. Both prefixes follow `${CONFLUENCE_BASE}`, the site's `/wiki` root:

```
${CONFLUENCE_BASE}/api/v2/     # v2
${CONFLUENCE_BASE}/rest/api/   # v1: legacy + CQL search
```

The official documentation is split the same way, at `https://developer.atlassian.com/cloud/confluence/rest/v2/` and `https://developer.atlassian.com/cloud/confluence/rest/v1/`.